**Pointing the Python SDK at a self-hosted Managed Agents server**

*How do I tell my client to hit our server and not Anthropic's? Must I change every constructor call?*

No code change is needed. The official SDK and the `ant` CLI take the address of a self-hosted Claude Managed Agents server from `ANTHROPIC_BASE_URL` and its server API key from `ANTHROPIC_API_KEY`. With both environment variables set, a client built without arguments talks to your server:

```python
from anthropic import Anthropic

client = Anthropic()
```

Every `ant` command in that terminal, such as `ant beta:agents list`, goes there too.

Raw HTTP is the exception. A cURL request names its host in the URL, so swap `https://api.anthropic.com` for `$ANTHROPIC_BASE_URL` before sending it.